A landscaping firm's scheduling agent can pause on three sorts of action, and its developer has stubbed out three reply functions in Rust, expecting a different message format for each. Two of the stubs can be deleted.

Claude Managed Agents (beta) uses a single event to answer any paused call. `user_tool_confirmation(id, decision)` serves `AgentToolUse`, `AgentMcpToolUse` and `AgentCustomToolUse` alike. The `id` is the call's own `id` field, and the decision is `Allow` or `Deny`.

```rust
use anthropic::types::beta::sessions::events::{
    BetaManagedAgentsEventParams as UserEvent,
    BetaManagedAgentsUserToolConfirmationResult as Decision, EventSendParams,
};

let events = client.beta().sessions().events();
let confirm = |id: &str, allowed: bool| {
    let decision = if allowed { Decision::Allow } else { Decision::Deny };
    let event = UserEvent::user_tool_confirmation(id, decision);
    events.send(EventSendParams::builder().session_id(&session.id).events([event]).build())
};
```

Call `confirm(&call.id, allowed).await?` for each call whose `evaluated_permission` is `Ask`. Let a person or your own rule supply `allowed`, and deny when nobody is watching the run.